**What does `ant apply` do for Claude Managed Agents, and why did a `claude-lock.json` show up after I ran it?**

`ant apply` is the `ant` CLI command that syncs an agent defined as a file with Claude Managed Agents (beta). You describe the agent in a version-controlled file, run `ant apply`, and the command records the agent's ID in `claude-lock.json`. That is the file you noticed.

This is one correct way to handle setup, because it keeps agent creation out of your runtime code. Each run of your application loads the recorded ID and calls `sessions.create()` to start a session against that agent.

One rule comes with this workflow: make later changes by editing the agent's file and re-running `ant apply`. An update made outside the files makes the next `ant apply` refuse to run.